Grace is a mobile developer whose team keeps its code on Bitbucket. Her Claude Code sessions run in a self-hosted environment, on a runner that the company's infrastructure team manages. A session she starts fails with `This runner couldn't reach bitbucket.org over SSH`. She checks her laptop's SSH setup, but the message names the runner.

The instructions she needs are in the runner's log, which contains SSH config steps to follow. Claude Code gives two routes. Someone with access to the runner follows those steps directly. Someone without it asks the team that manages the runner to follow them.

Grace doesn't operate the runner, so she sends the error text to the infrastructure team and asks them to apply the SSH config steps from the log. The variant `could not reach bitbucket.org over SSH` is handled identically.